**Q: I can't find the default workspace setting for my Linked billing app in the Claude Console. Where is it, and which workspace qualifies?**

It stays hidden until you've saved an operator service account, the account that bills your linked customers. After that, open the app's **Client authentication** tab and look under the operator for **Default workspace for platform auth mode OAuth tokens**. Click **Choose workspace**, pick one, and click **Save**. The workspace can't be archived, and the service account must be a member of it. Your organization's built-in workspace named **Default** is always selectable, since every service account belongs to it. Requests using a customer's own access token run in the workspace you choose. Linked billing is in beta on the Claude API.